Knowing what work is coming and which leads are due a follow-up is the benefit Bonsai claims for one part of its Claude plugin. Three actions support it: tracking leads, setting deal values, and moving deals through the user's own pipeline stages. Bonsai, a business tool for freelancers, solopreneurs and consultants, lists these actions in the Claude marketplace under the key feature named Deals.